`egressProxyPacUrl`, the Claude Desktop key that points to a proxy script, changed in v6.28899.2 (2026-11-19). In local Code sessions, tools can now skip the proxy for GitHub hosts that the script answers `DIRECT` for. The key's help names those hosts. If the script answers `DIRECT` for all of them, every `github.com` subdomain skips the proxy too. The change does not apply on the Claude API or in sessions that a Claude apps gateway manages.